Reinsertion of a removed `thinking` block is an unsafe operation under preserved thinking, the Claude API mechanism that verifies replayed thinking blocks. After a client has left a block out and continued the conversation, the model may produce new thinking blocks during that block's absence. Sending the old block again invalidates those newer blocks. The initial removal can be perfectly acceptable, for example when it trims from the start of the history, yet reversing it later is not.